**Q: I understood that everything Claude Sonnet 4.5 writes is watermarked regardless of request settings. Correct?**

There are two conditions. As announced on November 16, 2026, text generated by Claude Opus 4.6, Claude Opus 4.5, Claude Sonnet 4.5, and Claude Haiku 4.5 carries Anthropic's text watermark on supported platforms, which the Claude Help Center article "How Claude marks AI-generated content" lists. The platform is therefore the first condition.

Request parameters are the second. If a request to one of these four models sets `temperature`, `top_p`, or `top_k` to a non-default value, the text might not carry the watermark. Note also that Claude Sonnet 4.5 was retired on the Claude API on November 30, 2026.